# Code review: flattening connector requester entries in Python

This Python function turns one parsed entry from the Claude API's List Connector Request Requesters endpoint into a report row. The endpoint lists members who asked for a directory connector. It sits in the beta Connectors API (header `anthropic-beta: ce-connectors-2026-09-16`), available to Claude Enterprise organizations only, not to Claude Platform (Claude Console) organizations or those with HIPAA readiness enabled.

```python
def to_row(entry):
    return (
        entry["actor"]["name"],
        entry["resolved_by"]["name"],
        entry["resolved_at"][:10],
    )
```

**Comment 1: `resolved_at` can be null.** It is an RFC 3339 string such as `"2019-12-27T18:11:19.117Z"` only after a decision. For a `pending` request the slice fails on `None`. `created_at`, in the same format, is always a string and says when the member asked.

**Comment 2: `resolved_by` is not always a person.** When an organization member made the decision, it matches the `user_actor` layout of `actor`: `email_address`, `name`, `type`, `user_id`. It may also be null or represent an Admin API key, so check `type` before reading `name`.

**Comment 3: the row drops useful fields.** An entry has `actor`, `created_at`, `directory_connector_id`, `resolution_id`, `resolved_at`, `resolved_by`, `status` and `type`. Only `type` is constant, always `connector_request_requester`.

Revised version:

```python
def to_row(entry):
    decider = entry["resolved_by"]
    is_member = decider is not None and decider.get("type") == "user_actor"
    return {
        "connector": entry["directory_connector_id"],
        "requester": entry["actor"]["name"],
        "asked_at": entry["created_at"],
        "status": entry["status"],
        "resolution_id": entry["resolution_id"],
        "decided_at": entry["resolved_at"],
        "decided_by_member": decider["name"] if is_member else None,
    }
```